An integration partner of an event-catering agent reports "it just fails" and can't say what the response contained. The developer searches the log of the self-hosted Claude Managed Agents server, finds no error text, and starts building a small proxy to capture responses.

The server can record those messages itself. `logging.errors` (`CMA_LOGGING__ERRORS`) controls whether the log includes the error messages of `4xx` and `5xx` responses, and it is `false` by default, which explains the missing text. Turn it on in the settings file and restart the servers:

```yaml
logging:
  errors: true
```

On Docker Compose the file is `compose.config.yaml`; on Kubernetes it is the `server.config` value of the server Helm chart. One consequence to weigh first: an error message can quote a value that the client sent, so pieces of the partner's requests may appear in the log.